**`pydantic.ValidationError` and `AnthropicError` after a schema mismatch**

`pydantic.ValidationError` in the Claude Python SDK, and `AnthropicError` in the TypeScript SDK, are what `client.messages.parse()` raises when a response stops with `schema_enforcement_failed` and its JSON is cut short. A stream helper with an output format raises the same thing. The stop reason, available on models later than Claude 5.5, isn't named in the error. Either catch it, or switch to `client.messages.create()` and check before parsing, as in Python:

```python
if response.stop_reason == "end_turn":
    texts = [block.text for block in response.content if block.type == "text"]
    data = json.loads(texts[-1])
```